**Worked example: picking tool types for a research assistant on Claude in C#**

A developer is building a research assistant with the Anthropic C# SDK. It has four requirements, and every one maps to a non-beta feature, so all requests use `client.Messages.*` and `Anthropic.Models.Messages`.

*Requirement one: search the web.* The model is `claude-opus-5-6`, and the deployment is neither Vertex nor Foundry hosted on Azure. The developer picks `WebSearchTool20260318`, which offers dynamic filtering and applies to Claude 4.6 and later models, Fable and Mythos among them. With an older model, on Vertex, or on an Azure-hosted Foundry deployment, the choice would have been `WebSearchTool20250305()`.

*Requirement two: tool search.* The class is `ToolSearchToolRegex20251119`, and its `Type` property has to be written out. The first two requirements give this list:

```csharp
Tools = [
    new ToolUnion(new WebSearchTool20260318()),
    new ToolUnion(new ToolSearchToolRegex20251119
    {
        Type = ToolSearchToolRegex20251119Type.ToolSearchToolRegex20251119
    }),
]
```

*Requirement three: produce output with Agent Skills.* In a separate request, the developer builds a `ContainerParams` with `Skills = [new SkillParams { ... }]` and includes `CodeExecutionTool20260521`. To collect the output, the program calls `client.Files.Download(fileId)` and then invokes `ReadAsStream()` on what that call returns.

*Requirement four: programmatic tool calling.* For this request the code execution type is `CodeExecutionTool20260120`, a different date suffix from the Agent Skills one. The developer also works with `ToolResultBlockParam` and `ContentBlockParam`, the other two key types for the feature.